Consider two people headed for the same Claude Enterprise group: one has been in the organization for months, and the other has yet to be invited. The first is added straight away by `user_id` through the Admin API's add-group-member endpoint. The second would trigger a 404 there, so the group is named on the invite and assigned on acceptance. Because group assignment can grant the permissions of the group's roles, the key must carry `write:rbac_groups` whenever invite creation includes a non-empty `rbac_group_ids`.